**Four Questions About Fine-Grained Tool Streaming on Claude Platform**

*What does the feature change?*
In standard tool-use streaming, the API buffers and validates each parameter value before sending it. Fine-grained tool streaming removes both steps, so the input for a tool reaches the client while Claude is still writing it. The first fragment of a large parameter, such as a document or a block of code, shows up sooner. The cost is that the assembled input can be partial or invalid JSON, and the client has to guard its parse.

*Is it limited to the newest Claude models?*
No. Every model has it. A request to `claude-haiku-4-5-20251001` can use fine-grained tool streaming, and so can a request to `claude-opus-5-6`. To turn it on, set `eager_input_streaming` to `true` on a user-defined tool and enable streaming on the request.

*Which platforms offer it?*
Seven do, each through the Messages API:

1. Claude API
2. Amazon Bedrock
3. Amazon Bedrock (bedrock-runtime)
4. Claude Platform on AWS
5. Claude Models on Google Cloud (Anthropic managed)
6. Claude Models on Google Cloud (Google managed)
7. Microsoft Foundry

*What is its data handling status?*
There are two entries, and they are worded differently. For zero data retention (ZDR), the feature is eligible, with the qualification that restrictions apply to Covered Models. For HIPAA readiness, it is eligible. Availability on every model and ZDR status are separate matters: a model can support the feature and still fall under the Covered Models restrictions.